**New analyst here. Beyond the headline beat or miss, what metrics is the earnings command in Anthropic's equity-research plugin supposed to analyze?**

The earnings command in the anthropics/financial-services repository has a separate part called "Key Metrics Analysis" with four items. First is the revenue breakdown by segment and geography. Second is margin trends at three levels: gross, operating and net. Third is guidance, which Claude classifies as raised, maintained or lowered. Fourth is updated forward estimates. In the finished earnings update report, pages 4-5 hold the key metrics and guidance material, which the template lists as margin analysis, a full-year guidance comparison and updated quarterly estimates.